**Reusing the parent's cache from the first request**

For spawned work in Claude Code to read the parent conversation's prompt cache immediately, its request has to begin with the same prefix as the parent's. That requires an exact copy of three things: the system prompt, the tools, and the conversation history. An ordinary subagent does not meet the condition and warms a cache of its own. The kind that carries over all three unchanged, and so hits the parent's cache on its first request, is a fork.